"The profile already knows our server, so why set anything else?" A developer on a subway-signage team puts that question to a colleague while trimming the setup steps for their self-hosted Claude Managed Agents server. The profile is `cma-server`, the `ant` CLI profile written by `cma-server-admin login`.

Two behaviors of `ant` answer him. First, `ant beta:worker` commands ignore `--profile`, so passing the flag has no effect on them. Second, other commands stop using the active profile after `ant auth logout`. In either case, if `ANTHROPIC_BASE_URL` is unset, the request can go to `api.anthropic.com`, and any key, secret, or other data in it travels along.

The step therefore stays. In a terminal kept for this server, away from Claude Code and `docker compose`, he sets the variable to the URL that the login used:

```bash
export ANTHROPIC_BASE_URL=https://cma.example.com
```